A job of 150,000 Claude requests will not fit in a single asynchronous batch, and neither will a 300 MB payload of fewer, larger requests. Each has to be split across several batches. The ceilings behind this are 100,000 requests or 256 MB per batch, and they belong to the Message Batches API, the Claude API feature for running Messages API requests asynchronously.